A video editor running KDE Plasma on Debian 12 is puzzled. KDE Wallet works fine, yet the Claude desktop app keeps telling him "Your sign-in won't be saved on this device".

Claude Desktop on Linux (beta) saves the sign-in in the desktop's keyring, and his system has two of them. KDE Wallet comes with the Plasma desktop, and GNOME Keyring is installed alongside it. The two conflict, so Claude Desktop can show this notice even when KDE Wallet itself is working. He should remove the extra keyring:

```bash
sudo apt remove gnome-keyring
```

After removing it, he restarts the computer. He then opens Claude Desktop, signs in, quits, and launches it again to confirm that he is still signed in.